Marisol directs customer support for a travel booking site. Next month her agents will start viewing customers' browsers live to help them finish bookings, and she has been asked for a short list of habits the rollout should follow.

The customer support co-browsing guide in the partner-built Zoom plugin, kept in the GitHub repository anthropics/knowledge-work-plugins, names five best practices for Zoom Cobrowse SDK deployments:

1. Clear privacy disclosure means telling the customer what the agent can see.
2. Selective masking means hiding fields by default and unmasking if needed.
3. Session logging covers all sessions and the actions agents take.
4. Agent training covers privacy controls and annotation practices.
5. Customer consent is obtained explicitly before a session starts, and the customer can end it anytime.

Marisol can turn those five headings into her rollout checklist, with an owner beside each one.